**A host with no rule works, and a host with a rule refuses**

A developer of a weather dashboard sees something odd in his team channel. Claude reaches sites that nobody wrote a rule for, but a `POST` to `status.example.com`, which he explicitly allowed, is refused.

Both results follow from Agent Proxy, Claude Tag's network layer. When no domain entry (an allow or block rule in a Claude Tag Bundle) and no credential matches a request, Agent Proxy follows the network access setting of the channel's environment, the sandbox that Claude works in.

There is an exception. If an entry names the host and allows only some methods, which is the default, or only some paths, Agent Proxy refuses unmatched requests to that host. His default allow entry covers `GET`, `HEAD`, and `OPTIONS`, so `POST` fails. He lists `POST` in the entry's `methods` through the Claude Tag API (beta, Claude Enterprise organizations only).